A `denyWrite` entry in Anthropic Sandbox Runtime (srt) on Linux normally gets a mount point when its path is absent, because bubblewrap denies paths by mounting over them. That is impossible where a file lies above the path, as when `f` is a file in the entry below. In that case the file itself is bound read-only, which keeps it there.

```
denyWrite: ["f/x"]
```